Months of engineering work was once the cost of a messaging integration such as Signal, said William Bondurant, CTO of RAINN, the organization that runs the National Sexual Assault Hotline. His small team now needs a fraction of that time, and he credits Claude Code. Bondurant tied efficiency to the mission: money that isn't spent hand-building channels can instead support RAINN's victim services.